A company whose legal team cannot pull leave data from an HR information system (HRIS) can still track leave in claude-for-legal's employment-legal plugin. In that case leaves are kept in a local register file maintained by hand, and the user enters any open leaves by running `/employment-legal:log-leave`. Where HRIS access exists, leaves are pulled in automatically instead. Which of the two modes applies is settled by the HRIS question in the plugin's `cold-start-interview` setup skill, whose answer feeds `/leave-tracker` and `/log-leave`.